# Decision record: who owns retries for Claude API calls?

**Context.** Our job queue reschedules failed work. The Claude SDKs also retry, up to two times by default, which makes three attempts per call. With both active, three queue attempts could become nine requests.

**Option A: the SDK owns retries.** For each failed attempt, the SDK makes two decisions.

1. It decides whether to retry. An `x-should-retry` header of `true` or `false` settles it. Without that header, connection errors, timeouts, 408, 409, 429, and any status from 500 up are retried. Some create methods in the Go SDK are retried in fewer cases.
2. It decides how long to pause. A `retry-after` header sets the wait. Otherwise, exponential backoff runs from 0.5 to 8 seconds.

**Option B: the queue owns retries.** We set the client option to `0`, which turns SDK retries off.

| SDK | Option |
| --- | --- |
| Python | `max_retries` |
| TypeScript, PHP | `maxRetries` |
| Java | `.maxRetries()` |
| C# | `MaxRetries` |
| Go | `option.WithMaxRetries()` |
| Rust | `.max_retries()` |

The queue would then take on the same duties as code that uses no SDK: honoring both headers, backing off, and enforcing a retry limit.

**Decision.** We chose option A and left the default count in place.

**Consequence.** The queue still needs a ceiling on rescheduling after a 429. When the monthly spend cap is the cause, repeating the request does not help, because it fails until access resumes. The queue therefore parks a job once it reaches our retry limit.